The `cold-start-interview` skill of Anthropic's product-legal plugin (repository anthropics/claude-for-legal) gives Claude a notice to deliver when the user is a non-lawyer, and says to deliver it once rather than on every output. The notice confirms that all features stay available: launch review, feature risk assessment, marketing-claims review and triage. It also explains that outputs will be framed as research for attorney review, not as verdicts, so "cleared to ship" becomes "here's what I found and here are the questions to ask before you ship."